**Checking whether an account can submit a connector or plugin**

An author who is eligible to submit a plugin to Claude's directory is also eligible to submit a connector, because one set of plan, role and organization requirements covers both kinds of submission. Confirming that the account can submit is part of the checklist to finish before opening the developer portal. On the plan side, what the account needs is any paid Claude plan.